**Q: I'm new to the Zoom Video SDK. Do participants' videos just show up on the page once I join a session, or do I have to do something?**

You have to do something. According to the `build-zoom-video-sdk-app` skill in the partner-built Zoom plugin for Claude (GitHub repository anthropics/knowledge-work-plugins), the Zoom Video SDK is event-driven. Your app must listen for the events the SDK emits and render videos in response to them. On the web, that means registering handlers with `client.on(...)`, where `client` is the object returned by `ZoomVideo.createClient()`. The skill names three required events: `peer-video-state-change`, for another participant's video turning on or off, and `user-added` and `user-removed`, for participants joining and leaving.